**Publishing your own skill without waiting for approval**

A reviewer in a Claude Team or Enterprise organization does not queue behind the review process for a skill or plugin they built themselves. If you are an Owner, or your role has Libraries at "Can manage," your item reaches the organization library immediately. The timing differs on an Enterprise plan that uses Skill and plugin security scanning, where the item goes live after it clears the scan. The control you click in either case is "Publish to org."